# Design note: joining Claude Code token claims to runner identifiers

**Context.** We run a Claude Code self-hosted environment (public beta, Team and Enterprise plans). Our internal service verifies each session's `CLAUDE_CODE_SESSION_ACCESS_TOKEN` JWT, and our runner hooks record their own identifiers. We want to match a verified request to the hook records for the same session and user.

**Session key.** The claim `ccr:session_id` holds the session ID as `cse_...`. The same string ends the `sub` claim, which reads `ccr:session:<session_id>`, and is the value of `CLAUDE_CODE_REMOTE_SESSION_ID`. Lifecycle hooks see `CLAUDE_RUNNER_SESSION_ID`, which uses a different prefix, so we convert the verified payload's value in Python:

```python
hook_session_id = "session_" + payload["ccr:session_id"].removeprefix("cse_")
```

**User key.** No conversion is needed for `ccr:account_id`, the creating user's Anthropic account ID. It is a tagged `user_...` ID, identical to `act.sub` with `user:` removed. The spawn-runner hook's `CLAUDE_RUNNER_ACCOUNT_ID` carries that value and `--lock-to-account` accepts it, so plain string equality works across all three. Sessions created by our service identity lack the claim.

**Other claims we use.**

| Claim | Meaning |
| :- | :- |
| `iss` | Always `ccr` |
| `ccr:role` | Always `session_worker` for session tokens |
| `ccr:org_id` | Anthropic organization ID |
| `jti` | Unique identifier of the token |
| `iat`, `exp` | Unix timestamps; four-hour default lifetime, eight-hour maximum |

**Rejected option.** We considered joining on `account_uuid`, `organization_uuid`, or `account_email`. These flat claims are backward-compatibility duplicates that may be removed, and `account_email` is missing whenever `act.email` is. Identity comes from the `ccr:*` namespace and from `act`, the RFC 8693 delegation chain object.

**Parser rule.** Tokens can carry additional claims. Our parser ignores any it doesn't recognize.